Keeping an eye on competitive intelligence is one use that customers make of a certain Claude Marketplace plugin, by its listing's account, and the listing names datasets for competitive context. They are RAPS/DIA news, PubMed, SEC filings, and patents together with PTAB decisions. The plugin whose claude.com page describes this coverage is Rhizome AI.